**Error reference: 404, `TypeError` and 400 after moving to `anthropic` Python SDK 1.x**

An upgrade from 0.x to 1.x of the `anthropic` Python package can surface errors from two places. A `TypeError` comes from the SDK itself. A 404 or 400 comes from the Claude API and concerns the model.

| Error | Typical trigger | Fix |
|---|---|---|
| 404 | A retired model such as `claude-2.x` or `claude-instant-*` | Choose a served model |
| `TypeError` | `temperature`, `top_p` or `top_k` passed as an argument | Delete the argument (default fix) |
| `TypeError` | A dict passed as `output_format` to a helper | Move it to `output_config={"format": {...}}` |
| 400 | A sampling parameter reaches Claude Opus 4.7 or later | Remove it from the request |

**404.** Programs still written for Text Completions, the older prompt-string API that 1.x removed, usually pin a retired model. No SDK version avoids that 404. While porting to Messages, keep the model if it is still served. Otherwise use `claude-opus-5-6` so the code runs, then validate the old prompts against it.

**`TypeError` on sampling arguments.** The three names left the signatures of `messages.create()`, `messages.stream()` and `messages.parse()`, the matching `beta.messages` methods, and `beta.messages.tool_runner()`.

**`TypeError` on `output_format`.** `messages.stream()`, `messages.count_tokens()` and `beta.messages.stream()` accepted a raw dict or TypedDict in 0.x and refuse one in 1.x. On `beta.messages.create()`, `beta.messages.count_tokens()` and batch params, the parameter no longer exists.

**400.** Claude Opus 4.7 and later refuse every request that carries `temperature`, `top_p` or `top_k`. Setting the parameter to its default value does not help, because its presence alone causes the error.